**Q: Minting tokens often is annoying. Can I give my Linked billing client assertion a long expiry and reuse it for days?**

Keep the expiry short. A client assertion is the JWT that your identity provider issues so your back end can prove to `auth.claude.com` that a request comes from your OAuth app. It is part of Linked billing, the Claude API beta where customers pay through their own Claude organization.

Its lifetime should stay within your issuer's maximum lifetime, which defaults to 1 hour. The reason to go short is interception: whoever captures an assertion can use it right up to its expiry, so a longer lifetime gives them a longer window to present it as your app.